On the transparency log endpoints of the Claude Compliance API, a 404 `not_found_error` with the bare message `Not found` has an extra possible meaning. Elsewhere that body usually signals a missing or wrong-type credential or a nonexistent path. Here, a request made with a valid key can also receive it, because there may be no log that this particular key can read.